One morning a property manager finds that her overnight agent updated the wrong rental listing. Her developer cannot explain why, because the system kept only the final result.

Anthropic's article "Best practices for computer and browser use with Claude" (May 2026) recommends monitoring and logging for any computer use deployment. The log should hold the full sequence of actions the agent takes, including screenshots at each step.

Anthropic gives three uses for this record. It lets the team detect anomalous behavior. It lets them audit what happened when something goes wrong. It also supports a feedback loop that improves the system's robustness over time. The advice is one of Anthropic's practices for guarding against prompt injection, meaning adversarial instructions in content the agent encounters, and it applies whether or not classifiers are in use. The developer's fix is to save each action together with its screenshot.